**Q: Claude API, Python, three tools. How does Claude know all three exist?**

Pass all three schemas together in the tools list of the request. A schema is the definition of a tool that Claude receives, and the tools list tells Claude what it can use during the conversation. The Claude Academy course "Building with the Claude API" does this inside its conversation loop, `run_conversation`, using the course's own `chat` helper function:

```python
response = chat(messages, tools=[
    get_current_datetime_schema,
    add_duration_to_datetime_schema,
    set_reminder_schema
])
```

That single call tells Claude about the course's three reminder-system tools: one gets the current date and time, one adds a duration to a date and time, and one sets a reminder. When you build another tool, its schema joins the same list.